`lam_vm_edr_extension_install_completed` is an `info` event that Claude Desktop sends to an OpenTelemetry collector when Claude's virtual machine (VM) reports that the EDR (endpoint detection and response) package's `install.sh` exited with code 0 and Claude Desktop accepts that report. Its counterpart, `lam_vm_edr_extension_install_failed`, has severity `error` and covers a run that ended any other way. A VM start produces at most one of the two, and the feature has no other events. When the cause of a failure lasts, the failed event repeats at every start.